# How to fix error C2259 on a Zoom SDK listener

A Windows Meeting SDK project can fail to build with a message like this one:

```
error C2259: 'AuthServiceEventListener': cannot instantiate abstract class
note: due to following members:
'void IAuthServiceEvent::onNotificationServiceStatus(...)': is abstract
```

According to the virtual method guide in the partner-built Zoom plugin (`anthropics/knowledge-work-plugins`), the cause is that the listener class lacks an implementation of at least one pure virtual method, meaning a method marked `= 0` in the SDK's interface header. The guide resolves it in four steps.

1. Read the compiler output carefully, because the notes below the error name the missing methods.
2. Find each method's signature in the SDK header file.
3. Add the method to the .h file and to the .cpp file.
4. Mark the declaration `override` so that a mismatched signature is caught.

In the message above the missing member is `onNotificationServiceStatus`, a Windows-only method, so both additions go inside `#if defined(WIN32)` blocks:

```cpp
// In .h file
#if defined(WIN32)
void onNotificationServiceStatus(SDKNotificationServiceStatus status, SDKNotificationServiceError error) override;
#endif

// In .cpp file
#if defined(WIN32)
void AuthServiceEventListener::onNotificationServiceStatus(SDKNotificationServiceStatus status, SDKNotificationServiceError error) {
    // Empty implementation is fine if you don't need this
}
#endif
```

An empty body is acceptable here when the app doesn't need the notification, and the same allowance covers other unneeded callbacks. The guide stubs out `AuthServiceEventListener::onLogout()` for an app without user login, where it never fires, and `MeetingServiceEventListener::onAICompanionActiveChangeNotice(bool bActive)` for an app that doesn't care about AI Companion status.